**One account refuses to match the baseline**

A DevOps engineer at a parcel-locker company keeps a baseline document in which every optional feature is off unless a team uses it. One Claude Console organization fails the comparison: activity recording is on, and nobody there can change it. This organization accepted the terms for Enterprise Frontier Safeguards (EFS).

The mismatch is by design. Safety Cases and Access Transparency need the Compliance API, so a Claude Console organization with EFS can't turn the Compliance API off itself. For a linked Claude Console organization with EFS, the Compliance page (`platform.claude.com/data-controls/compliance`) shows the **Compliance API** toggle locked on, and the Admin API's Get Compliance Settings endpoint reports `state.type` as `enabled`.

The baseline should record "on" as the expected state for this organization. If the company still wants it off, the request goes to its Anthropic account team or Anthropic support.